Removing a Skill from the command line with an Anthropic API key needs two values: the Skill's ID and the key itself. With those stored in `SKILL_ID` and `ANTHROPIC_API_KEY`, one curl command does the job, sending the key as a bearer token:

```bash
curl https://api.anthropic.com/v1/skills/$SKILL_ID \
    -X DELETE \
    -H 'anthropic-version: 2026-10-21' \
    -H "Authorization: Bearer $ANTHROPIC_API_KEY"
```

The command calls the Claude API endpoint named Delete Skill.